Validation of a customer-managed encryption key (CMEK) for a Claude API Workspace depends on the platform. Outside Claude Platform on AWS, the required key configuration contains a separate value that serves key validation. Claude Platform on AWS has no such value and checks the organization's own key, upon attachment, against the identifier of that Workspace's encryption compartment. A key policy with the compartment condition therefore has to contain the identifier first, before the key is attached. The identifier is `compartment_id` in the `BetaWorkspace` object returned by the beta Create Workspace endpoint.